`request_counts` is the field of a Message Batch object that tallies the batch's requests by state on Claude's Message Batches API. It has five keys: `processing`, `succeeded`, `errored`, `canceled` and `expired`. In the response to creating a batch of two requests, both are counted as processing and the rest are zero:

```json
{
  "request_counts": {
    "processing": 2,
    "succeeded": 0,
    "errored": 0,
    "canceled": 0,
    "expired": 0
  }
}
```